Sticker shock hit when a property manager saw the projected bill for testing its Claude-powered maintenance-ticket sorter on 600 tickets. The developer's first idea was to delete every other case.

An eval of a Claude API app has three levers for lowering cost: move the judge (the model that grades outputs) to a cheaper model, cache more aggressively, or trim the set to its discriminating cases.

Trimming uses evidence from the pilot, the small run made first. The developer ranks cases by signal and keeps the top K. The signals are:

- score variance across repetitions
- distance from the median
- judge disagreement

Cases that always pass or always fail reveal nothing from one round to the next, so they are the ones to drop. A trimmed set serves the round-by-round loop, and the full set still runs once on the baseline and once on the final winner.